**Chunk overlap**

Overlap is an addition to size-based chunking, the method that cuts a document into pieces of approximately equal character or word count for a RAG (Retrieval Augmented Generation) pipeline. With overlap, each chunk includes some characters from its neighboring chunks. That shared text preserves context better and avoids abrupt cutoffs, which addresses the cut-off words and lost context that equal-length splitting otherwise causes in a RAG system built with Claude on Google Cloud's Vertex AI.